**Step 11 of `custom-connector`: registration**

Step 11 of the `custom-connector` skill in Anthropic's Claude for Manufacturing plugin registers a connector, and it happens only after Step 10, the test on real records, has passed. The registration states concretely what the connector reaches, what it cannot do, how it refreshes, and which skills it now unblocks. Step 10 sometimes cannot run: there is no instance yet, access has not been granted, or the run is a test. The connector's status is then **Untested: not registered**, stated both in the reply and on the credential record.